**Q: I help run two separate Claude organizations. Can analytics chat put their usage side by side?**

No. Cross-organization comparisons aren't available in analytics chat, the Enterprise plan feature for asking Claude about usage in plain language. Results are always scoped to the organization you're signed into, so every chart and summary describes that one organization only.

Comparisons inside that organization are supported. You can ask "Show me spend by group" to see groups next to each other, "Compare spend on Claude vs Claude Code" to see products, or "now compare that to last month" to see an earlier period.